An IT administrator at a logistics firm wants new hires to spot the company's Claude Console organization during sign-up. The firm already uses single sign-on (SSO) with just-in-time provisioning, and she wonders whether she can run both approaches together.

She can't. Organization discovery, the Console feature that lets people find and join an organization by signing up with a business email address, isn't available for organizations with SSO enabled. While SSO is on, the feature doesn't apply, and the existing provisioning settings remain unchanged, including just-in-time provisioning.

Her choice is between the two. She can keep SSO, and the current provisioning stays in effect. If she wants organization discovery, she must turn SSO off first and then enable discovery as an Admin from the Security page.